Suppose a team lead starts a usage report with a group selected, and that group has since been deleted from the Claude Enterprise organization. The report is refused, after which the team lead is free to make another selection. The same happens with a department or cost center value that has ceased to exist. This is how smart reports treats outdated selections from delegates, the non-admin members who are given access to report on a chosen scope.